**Isn't prompt caching always a discount? My estimate for Claude Sonnet 5.5 priced every cached token below the normal input rate.**

The discount is on reads, while writes carry a premium. Claude Sonnet 5.5 has a base input price of $2 per million tokens, and the cache prices per million tokens fall on both sides of it:

- 5-minute cache write: $2.50
- 1-hour cache write: $4
- Cache read: $0.10

Split your estimate into written tokens and read tokens, and pick the write rate that matches the cache duration you use. Also drop any short prompts from the cached column, since Claude Sonnet 5.5 requires a prompt of at least 512 tokens before it can be cached.